**Helm install of an MCP tunnel: I went looking for a secret called `mcp-tunnel`. Isn't that always the name?**

That name is only the binary's own default. For MCP tunnels on Claude Platform (research preview), both `setup init` and `setup renew-cert` have an `--output` flag that accepts `dir:/path` for a directory or `k8s-secret:NAME` for a Kubernetes secret. The default, `k8s-secret:mcp-tunnel`, applies when the command auto-detects that it is running in a Kubernetes pod. The Helm chart passes its own value, `k8s-secret:<release>`, so look for a secret named after your release. Anywhere outside a Kubernetes pod there is no default, and `--output` is required.